# Decision guide: which fix fits a failing Zoom Team Chat bot

Four symptoms and their fixes are listed in the chatbot setup example of the Zoom plugin, a partner-built plugin in Anthropic's knowledge-work-plugins repository. The example's bot is a server that Zoom calls at a webhook address and that replies in Zoom Team Chat.

**Start with the basic test.** The example installs the bot from the Local Test page in Zoom Marketplace, where you click Add App Now and then Allow. After that, open Zoom Team Chat and type the slash command with `help` in any channel, which is `/mybot help` for the sample bot. The expected result is the bot's help message.

**Did URL validation fail?** URL validation is Zoom's check of the bot's endpoint address. Make sure the endpoint's reply contains `plainToken` and also `encryptedToken`.

**Do you see "Invalid signature"?** Compare the `ZOOM_VERIFICATION_TOKEN` value in your environment with the one in Zoom Marketplace, because the two must match. The sample server uses this token to check the signature on incoming webhook requests and answers with status 401 when the check fails.

**Is the bot not responding?** Confirm that ngrok, the tool that exposes the local server at an HTTPS address, is running. Then confirm that the URL is correct.

**Are messages not sending?** Verify that the Bot JID and the Account ID are correct. The Bot JID is the bot's identifier, shaped like `v1abc123xyz@xmpp.zoom.us`. The two values are stored in the `.env` file as `ZOOM_BOT_JID` and `ZOOM_ACCOUNT_ID`.